The annual member survey has closed, and a gym chain's marketing manager holds a CSV with hundreds of responses. Leadership wants slides, regional managers want a written report, and an analyst wants the numbers. Last year she built the three separately and their figures disagreed.

With file creation, Claude can read one dataset and produce several coordinated files that tell a consistent story. A single survey CSV can become:

- a PowerPoint presentation with key findings and visualizations,
- a detailed PDF report with an executive summary and recommendations,
- an Excel workbook with organized raw data and analysis tabs.

She shares the CSV with Claude and asks for all three deliverables by format. Each file keeps professional formatting and opens directly in Office or Google Workspace.